**In the MCP spec changelog, are deprecations lumped under Major or Other?**

They have their own heading. In the Model Context Protocol (MCP) specification's `changelog.mdx`, "Deprecated" and "Removed" are standing headings alongside Major, Minor, and Other.

When a proposal to deprecate a feature is accepted, its author records the deprecation under "Deprecated" in the changelog of the revision in which it takes effect. When Core Maintainers later remove a feature while preparing a release, the removal is recorded under "Removed". To see what a given revision is phasing out or deleting, check those two headings rather than scanning the Major, Minor, and Other entries.